A buyer has just named her choice for a finishing job and asks whether an order went out and how to tell the losing shops. The supplier-quote-request skill of Claude for Manufacturing tells Claude to say what the record is and is not: "Recorded: Example Finishing, decided by Dana Whitfield, 27 Oct 10:05. No purchase order has been raised and nothing has gone to any supplier." It then has Claude set the status to `decided` in the `## Sourcing events` block on the Open work page and save the selection record there as `sourcing/<event-id>/decision.txt`. Award and regret notes are drafts on request, one per supplier, each passed through the outbound check that applies to supplier emails. A regret note, written for a supplier that lost, never carries the winning price or the winner's name.